**Claude Code Mods: Questions and Answers**

*Why did Anthropic build mods?*
Anthropic said developers wanted more control over how Claude Code works and did not want to wait for the company to ship each feature. Hooks met part of that request, but they can't rewrite events, draw new UI, or replace features. Mods, which are small TypeScript functions, can do all three.

*Did developers see the design early?*
Yes. Anthropic shared the design on GitHub to get developer feedback ahead of the launch on October 1, 2026.

*Do users have to write the TypeScript themselves?*
No. Writing a mod by hand is one option. The other is asking Claude Code to create it, in which case it can write the code, install the mod, and hot reload it in the current session.

*What can a mod change on screen?*
Parts of the interface that Claude Code draws, like a tool result or a question from Claude, can be edited or replaced. A mod can add buttons and inputs too, and other mods can respond to presses. The targets available at launch were the terminal, the desktop app, or both.

*How are mods distributed?*
They travel inside plugins and work in the Claude Code CLI and desktop app. Plugins that include mods come from the Claude directory or from running `/plugin` in the CLI. An author shares a mod by packaging it in a plugin and submitting it to the directory.

*Can an organization limit where mods come from?*
Existing plugin controls apply, so admins can allow or block plugin marketplaces. An owner does this in the admin console on Team and Enterprise plans. For Claude API and third-party API plans, admins push managed settings to users' machines.